Losing 3.3 points on one research agent and losing as many as 34 points elsewhere were both results of the same Claude API adjustment in Anthropic's tests, with the size of the loss depending on task and model. In exchange, requests ran faster and long coding tasks got cheaper: about 30% to 52% below the cost of `high` at `medium`, and about two thirds below it at `low`. The adjustment is lowering the effort level.